**Q: I set `codeModeWithSandboxEnabled` to `true` in our MDM profile for Claude Desktop on 3P, and I assumed that overrides everything. Code Mode still won't run. What did I miss?**

That key, available in Claude Desktop 19.39161.0 or later, only lets Code Mode coexist with the sandbox. Code Mode, the experimental Claude Code feature in which Claude writes scripts that call its tools, still stays off on an MDM-configured device when `allowedWorkspaceFolders` is set or when built-in tools are limited. Those limits are `disabledBuiltinTools` removing a tool from Code sessions, and `builtinToolPolicy` setting a tool or rule to `"ask"`.

Also confirm that `sandbox.allowCodeMode` is `true` in any Claude Code managed settings that require the sandbox. Before you relax a limit, remember that Code Mode scripts run unsandboxed and can reach hosts outside `allowedEgressHosts`.